Two brothers run a boat-rental marketplace whose booking bot uses Claude Models on Google Cloud (Anthropic managed). The older one is taking over account-wide chores and assumes his current role, `roles/claude.user`, is enough, since he can already do anything he likes with files and batches.

That role covers workspace resources. Some routes are organization-level, meaning they act on the Anthropic organization as a whole rather than on one workspace. The permissions checked on the organization come with `roles/claude.admin`, whose display name is Claude Admin. This Google Cloud IAM role allows everything `roles/claude.user` allows and adds those organization permissions, so he loses nothing by switching. It is granted on the project:

```bash
gcloud projects add-iam-policy-binding my-project-id \
  --member="user:owner@example.com" \
  --role="roles/claude.admin"
```

Of the three predefined roles, this is also the only one that lets him open the Claude Console.